Should your storage code refuse or replace when Claude asks to write a file whose path is taken? The Claude API memory tool, whose file operations your application executes, accepts either decision. Replacing the old contents is valid, while the reference behavior is to answer with an error such as `Error: File /memories/notes.txt already exists`, following the template `Error: File {path} already exists`. Plan for the collision, because Claude's tool description presents the operation as one that "creates or overwrites" a file. The command in question is `create`.